`client.messages.create(...)` creates a message through the Messages API in the Anthropic Python, TypeScript and Ruby SDKs, and TypeScript awaits it. C# spells the call `await client.Messages.Create(...)`, Java spells it `client.messages().create(...)`, and PHP spells it `$client->messages->create(...)`. Go departs from the "create" name. Its method is `client.Messages.New(context.TODO(), params)`, where `params` is an `anthropic.MessageNewParams` value, and it returns a message and an error.